**Q: Port 6274 was busy on my laptop, so I started the MCP Inspector container with `-p 127.0.0.1:8080:6274`. Now every attempt to connect gives me a 403. What did I break?**

The remap changed your browser's origin to `http://localhost:8080`, while the Inspector inside the container is still on 6274. The two no longer match, so connects are rejected with `403`. Either of two fixes works.

Move the in-container port to 8080 as well:

```bash
docker run --rm -e CLIENT_PORT=8080 -p 127.0.0.1:8080:8080 \
  ghcr.io/modelcontextprotocol/inspector
```

Or keep your mapping and allow the new origins:

```bash
docker run --rm -p 127.0.0.1:8080:6274 \
  -e ALLOWED_ORIGINS=http://localhost:8080,http://127.0.0.1:8080 \
  ghcr.io/modelcontextprotocol/inspector
```

Keep the `127.0.0.1:` prefix in both cases, because a bare mapping publishes the port on every host interface.